**A Claude Code plugin install failed with "Command-sourced plugins are disabled". What is a command-sourced plugin, and did anything execute on my machine?**

It's a plugin whose marketplace entry has a `command` source: the marketplace declares a command, and running that command produces the plugin. Your administrator set `disableCommandPluginSources` in managed settings, so Claude Code refuses to run it. (`allowManagedHooksOnly` alone has the same effect when that setting is unset.) Installs and updates both stop with:

```text
Command-sourced plugins are disabled by your organization's managed settings
The plugin was not installed or updated and its command was not run.
```

The second line answers your other question: the command didn't run. Ask your administrator whether the plugin can be published from a source type that the policy allows.